# Incident review: cache reads fell after a settings menu shipped

**Background.** A research assistant on the Claude Messages API used prompt caching, which reuses a stored request prefix built in the order `tools` → `system` → `messages`. A change at any level invalidates that level and every level after it. A release added user-facing settings, and `cache_read_input_tokens`, the usage field that counts tokens retrieved from the cache, dropped.

**Findings, from most to least damaging.**

1. *A rewritten tool description.* The app inserted the user's project name into a tool's description. Editing a tool's name, description or parameters changes the first level, so the whole cache was lost.
2. *Switches for web search and citations.* Turning either feature on or off modifies the system prompt. The tools cache survived, and the system and messages caches did not.
3. *A fast mode button.* Moving between `speed: "fast"` and standard speed has the same reach: system and messages are invalidated, and tools remain valid.
4. *Per-turn `tool_choice` values and pasted screenshots.* A different `tool_choice`, or an image added or removed anywhere in the prompt, cost only the messages cache.
5. *An effort slider.* A new `output_config.effort` value can invalidate message blocks, and on some models the tools and system caches as well.

**Ruled out.** One code path began sending effort explicitly at the model's default. That is equivalent to leaving it out and invalidates nothing.

**Actions.** The project name moved out of the tool definition. Search, citations and speed are now chosen once per conversation. On models that support per-message effort, the slider sends its change in a `role: "system"` message inside `messages`, which leaves the cached prefix intact.